# Mods in Code in Claude Desktop on 3P

Mods are code that runs outside the sandbox in Code, the embedded Claude Code interface of Claude Desktop on third-party (3P). Users can load their own mods. The sandbox is how folder and network limits reach shell commands, and a mod runs outside it. Administrators are able to stop user-installed mods from loading.